**Curve, validity, and extensions of a self-made tunnel CA**

A `secp384r1` elliptic-curve key, the `-sha384` flag, and `-days 1825` describe the certificate authority that you make for a single Claude Enterprise MCP tunnel. It comes from `openssl req -x509 -newkey ec -pkeyopt ec_paramgen_curve:secp384r1 -pkeyopt ec_param_enc:named_curve -nodes -sha384 -days 1825`, run under `umask 077` in a directory that is new and empty. Its subject is `CN=MCP Tunnel CA`, with the extensions `basicConstraints=critical,CA:TRUE,pathlen:0`, `keyUsage=critical,keyCertSign,cRLSign`, and `subjectKeyIdentifier=hash`. Those 1825 days are 5 years, and replacement is due with more than 90 days left. The option is named "Your own CA".